Claude's lookups against a fishing cooperative's private catch-log MCP (Model Context Protocol) server never arrive, and the server's log is empty. The developer needs the hops in order so she can check each one.

With MCP tunnels on Claude Platform (research preview, access by request), cloudflared, the tunnel connector, first opens an outbound connection on port 7844 to the tunnel edge on Cloudflare's network, and it stays open. A request then moves like this:

1. Anthropic's back end sends it to the tunnel edge over outer mTLS (mutual TLS).
2. The edge carries it over the open connection to cloudflared.
3. cloudflared passes it to the proxy, Anthropic's routing container, on `localhost:8080`.
4. The proxy routes it by hostname to the upstream MCP server, here the catch log.

The response returns along the same path in reverse. cloudflared, the proxy and the upstream all run inside her network.